The helper that Marek built for his web shop edits configuration files the moment it receives a request. It often overwrites settings it never looked at, and he spends evenings undoing the damage.

Claude Code and Computer Use, two agents built on Claude, both show the behavior his helper lacks. The pattern is called "observe first, then act": the agent uses tools to collect information about its environment before it changes anything. Claude Code reads the existing files in a codebase before it updates one. Computer Use receives a screenshot from each tool call, so it knows the state of the interface before choosing its next action.

Marek should structure his own agent the same way. It needs tools that read the configuration files, and the tool that writes should come into play only once the existing contents are understood.